**The `evaluation` object and values your client has not seen**

The `evaluation` object on a Claude Managed Agents (beta) tool-use event records which permission policy produced a call's outcome. Its `type` names the policy, such as `always_allow`, `always_ask` or `auto`. Under `auto`, an `ask` or `deny` outcome also carries a `reason_code`, such as `high_risk` or `indeterminate`. Write your client so that it tolerates a `type` or `reason_code` it does not recognize and keeps processing the event. In the C# and Go SDKs these fields are `Evaluation`, `Type` and `ReasonCode`. Java and PHP use `reasonCode`.